A podcaster records interviews over Zoom and wants herself and her guest side by side on a shared backdrop, with their home offices hidden.

The Layers API reference in the Zoom plugin's zoom-apps-sdk skill (anthropics/knowledge-work-plugins) shows this two-person layout for the Zoom Apps SDK. The app paints a background on a 1280×720 canvas (`ctx` is its 2D context) and passes the `getImageData()` result to `zoomSdk.drawImage` at zIndex 0. It then draws each person above it at `zIndex: 1`, identified by `participantUUID`, with a position and size. The `cutout: 'person'` option removes their backgrounds.

```javascript
const imageData = ctx.getImageData(0, 0, 1280, 720);
await zoomSdk.drawImage({ imageData, x: 0, y: 0, zIndex: 0 });

await zoomSdk.drawParticipant({
  participantUUID: hostUUID,
  x: 40, y: 100, width: 580, height: 500,
  zIndex: 1, cutout: 'person'
});

await zoomSdk.drawParticipant({
  participantUUID: guestUUID,
  x: 660, y: 100, width: 580, height: 500,
  zIndex: 1, cutout: 'person'
});
```

The host appears on the left and the guest on the right.